**The `domains` list**

`domains`, in the SPIRE OIDC Discovery Provider's configuration, determines the host that serves a trust domain's OIDC discovery document and JWKS (its JSON Web Key Set of signing keys). Anthropic fetches these to validate the JWT-SVIDs, or signed workload tokens, presented for Claude API access. The list has to include the hostname found in SPIRE Server's `jwt_issuer`. With `jwt_issuer = "https://oidc-discovery.prod.example.com"`, the matching line is:

```text
domains = ["oidc-discovery.prod.example.com"]
```